**I'm building a research agent on the Claude API that searches, reads and takes notes for a long time before it writes a report. We're talking hundreds of tool calls. Is there a feature meant for this kind of job, or should I just hope it fits?**

Look at server-side compaction, a Claude API beta feature that needs the header `compact-2026-09-04`. A research report written over hundreds of tool calls is exactly the kind of long-running task it suits.

Every tool call your agent makes, and every result that comes back, is added to the conversation. That conversation must fit in Claude's context window, so the agent needs a way to shorten it along the way. Compaction provides one: Claude writes a summary of the older messages, and the much shorter summary takes their place.